The Zoom plugin's Contact Center Android runbook includes a fast decision tree, a short list that matches symptoms to causes, and its last entry concerns rejoin and resume. When rejoin or resume fails in a Zoom Contact Center integration, the tree points to a mismatch in the lifecycle callbacks or in the deep-link/scheme configuration. The plugin is kept in Anthropic's knowledge-work-plugins repository under `partner-built/zoom-plugin`.